**The rule exists, but the new channel ignores it**

Last month a developer at a concert ticketing company permitted Claude to reach a venue status host. It works in the support channel. In the freshly created festivals channel, the rule seems to have no effect.

That rule is a domain entry, which allows or blocks Claude's requests to named hosts, and it belongs to a Claude Tag Bundle. Its entries apply in the channels or workspaces that the Bundle is attached to. She should attach the Bundle to each channel or workspace where the entries should apply, including the festivals channel or its workspace.

While checking the setup through the Claude Tag API (beta, Claude Enterprise organizations only), she handles two kinds of ID:

- The Bundle has a `capp_` ID, such as `capp_011CZkZjLP1cWxj5EtMmdgbq`.
- An individual domain entry has an `apr_` ID, such as `apr_01Tk7mWb4XcQ9dF2yLs8Vn3e`.